Seat reservations at a cinema chain run through a Java service that gives Claude a booking tool. The developer wants the tool treated strictly against its input schema and, assuming this needs the beta endpoint, has started switching imports to `BetaTool*` classes. That switch is unnecessary.

Strict tool use on the Claude API is non-beta in the Java SDK. It is built with two types: `Tool`, which defines the booking tool, and the nested `Tool.InputSchema`, which describes its input.

```java
import com.anthropic.models.messages.MessageCreateParams;
import com.anthropic.models.messages.Tool;
```

The request goes out through `client.messages()`. If a builder method's name is unclear, running `javap -classpath <jar>` on the class lists its members, and a `cannot find symbol` compiler error points at any wrong guess.